**The `service_tier` parameter**

`service_tier` is an optional body parameter of the beta Messages API (`POST /v1/messages`) on Claude Platform. It accepts two values, `"auto"` and `"standard_only"`, and determines whether the request uses priority capacity, if that is available, or standard capacity. It relates to the different levels of service that Anthropic offers for API requests.

```json
"service_tier": "auto"
```